A product analyst uses Claude through her company's Vertex AI project to draft weekly reports. Her prompts are long paragraphs in which instructions and pasted data run together, and she keeps adding sentences in the hope that one will help.

"Prompt engineering techniques", a module in Claude Academy's "Claude with Google Cloud's Vertex AI" course, is the part to study. It comes directly after the prompt evaluation module. Following an opening lesson called Prompt engineering, it has four technique lessons: Being clear and direct, Being specific, Structure with XML tags, and Providing examples. Given her tangle of instructions and data, the XML tags lesson is the obvious one to look at closely, and the module's closing quiz lets her check what she has absorbed.